To tell Claude that a Python MCP server can accept a user's file, register the experimental File Uploads and Downloads extension on a low-level server: `server.extensions[FILES] = {"upload": {}}`, with `FILES = "io.modelcontextprotocol/files"`. In `mcp` 2.3.0, that server is `Server("example", on_list_tools=list_tools, on_call_tool=call_tool)` from `mcp.server.lowlevel`, where both handlers are your own functions. To stop calls without a token from reaching the tool, pass your `AuthSettings` object and your token verifier when you serve the connector over Streamable HTTP:

```python
app = server.streamable_http_app(
    json_response=True,
    transport_security=TransportSecuritySettings(allowed_hosts=["mcp.example.com"]),
    auth=AUTH,
    token_verifier=TOKEN_VERIFIER,
)
```